# Questions and answers on organization-level Compliance API activity types

The types below are values of the `activity_types[]` filter on the Compliance API endpoint `GET /v1/compliance/activities`.

**What is a taint?** It is a compliance marker on an organization, such as the one recording its HIPAA configuration. The feed reports a marker's addition as `org_taint_added` and its removal as `org_taint_removed`.

**Which type shows acceptance of the Business Associate Agreement?** `org_hipaa_self_serve_enabled` does. The person acting is a primary owner, who accepts the agreement and enables the HIPAA configuration in the self-serve flow.

**How is `org_hipaa_full_configuration_enabled` different?** It refers to the unified HIPAA configuration, which extends coverage to unified Claude, Claude Code cloud sessions and other cloud features.

**Do artifacts have a separate entry?** Yes. When an owner accepts the terms for using artifacts with the HIPAA configuration enabled, the type is `org_hipaa_artifacts_terms_accepted`.

**What triggers `org_external_storage_draining`?** External Storage, a bucket that the organization owns and registered, begins draining when the workspace update or archive that detached it leaves no workspace using it. New data stops going to the bucket once the detach takes effect, and existing data stays until it expires. An organization's update to the storage is logged as `org_external_storage_updated`.

**Where does "Let Claude work across apps" appear?** Turning the organization's setting on is `org_work_across_apps_enabled`, and turning it off is `org_work_across_apps_disabled`.

**Which type covers monitoring export for Office agents?** A change to the Office agents OpenTelemetry monitoring export settings is recorded as `org_office_agents_otlp_settings_updated`.